A campground's chat prompt lists what every pitch includes and which extras cost more. Its developer wants the broad question "What do you offer?" answered with a tidy overview, and needs a sample dialogue to show that shape.

The third sample in the Python `EXAMPLES` string of Anthropic's customer support agent guide for Claude is built this way. A shopper asks what Acme Insurance offers for cars. The assistant's reply restates `STATIC_CAR_INSURANCE`, the constant holding the product facts, as five bullets: liability, collision, comprehensive, medical payments and uninsured/underinsured motorist coverage. One sentence then mentions the optional coverages (rental car reimbursement, roadside assistance and new car replacement), and the reply closes by offering more detail.

The campground copies the structure with its own facts:

```text
<example 3>
H: What comes with a pitch?

A: Every pitch includes:
- Parking space
- Fire ring
- Shower access

Optional extras are an electric hookup and firewood.
Would you like more details on any of these?
</example 3>
```